**One landing page for parallel hill-climbing flows**

Several eval hill-climbing flows running side by side under `.claude/hillclimb/` each have their own report in their own directory. The claude-api skill's `/claude-api hillclimb` workflow can tie them together with an `index.html` containing a link to the report of each child flow. Generating it takes the full viewer, `build-report.mjs`, not the lite builder, and the option to pass is `--index`:

```
build-report.mjs --index .claude/hillclimb/
```